**A user profile on Claude Platform went from unrestricted to restricted, yet its `updated_at` stayed the same. Bug?**

No, that's expected. Changes to `enforcement_status` and `enforcement_actions`, the two fields that report Anthropic's open restrictions and bans on a user profile, don't reliably update `updated_at`. The timestamp is the wrong thing to watch.

Instead, list your user profiles at regular intervals with `enforcement_status[]=restricted` and `enforcement_status[]=banned`, request pages until `next_page` is `null`, and compare both fields with the values you saw last time. A profile that drops out of the list either shows no open action or was deleted. Anthropic sends no webhook events for these changes. On Claude Platform on AWS, the two fields don't always report actions.